A product lead is choosing a language model to write replies to customers, and she wonders what another company in the support business valued when it made the same choice. Anthropic's case study of Assembled, the support operations platform behind Assembled Assist, says the company selected Claude for its superior reasoning, reliability and natural conversational tone. Those qualities were tested when Assembled moved its workflows to Claude during a critical competitor outage. Co-founder John Wang reported the result: "Claude performed so well that we're reevaluating our entire model infrastructure. The reasoning capabilities are significantly better, and the conversational tone feels much more natural even out of the box." This is Wang's assessment at the time of the case study, which names Claude 3.5 Sonnet and Claude 3 Haiku as models Assembled was using in developing new features.